**Workspace API keys after a user is removed**

Workspace API keys on Claude Platform continue to work when a user is removed from the organization. The removal alone does not disable them, so offboarding with the Admin API should include a review of these keys. The Admin API can read existing keys and change their status. Keys in the Claude Code workspace follow a separate rule and stop working when the member who created them is removed.